**Everything here goes out through our corporate proxy, so I planned to set HTTPS_PROXY on the runners and let them reach the Agent Proxy that way. Fine?**

No. Claude Code self-hosted runners need a direct path to the self-hosted Agent Proxy, which is in public beta, so a corporate egress proxy must not sit on that route. Under the runner egress rule, which limits what runners can reach, `HTTPS_PROXY` stays unset on the runners.

Runners learn the Agent Proxy's location another way. Give each runner and orchestrator `https://<proxy-host>:8443` with the `--agent-proxy-url` flag or the `SELF_HOSTED_RUNNER_AGENT_PROXY_URL` environment variable, after allowing the hosts that sessions need.